A server-monitoring dashboard uses Claude Platform on AWS. Its log tool returns huge outputs, and the engineer has written a crude truncation step that sometimes cuts off the actual errors.

Programmatic tool calling can replace that workaround. Claude writes code that calls the log tool inside a code execution container and filters the output before it reaches the context window. The engineer needs the code execution tool at version `code_execution_20260120` or later and a supported model.

Through the Messages API on Claude Platform on AWS, the supported models are Claude Fable 5.2, Fable 5.1 and Fable 5; Claude Opus 5.6, Opus 5.5, Opus 5, Opus 4.8, Opus 4.7, Opus 4.6 and Opus 4.5; Claude Sonnet 5.6, Sonnet 5.5, Sonnet 5 and Sonnet 4.6; and Claude Haiku 5.5. Claude Mythos models are absent from this list.